# Worked example: project activity broken out by member

An administrator wants to see, for 2 March 2026, how much each member used each chat project. The Claude API's beta endpoint Get Chat Project Usage fits, since it returns per-project activity metrics for an organization. Two conditions apply: the organization is on a Claude Enterprise plan, and the API key holds the `read:analytics` scope.

An ungrouped request would not show members, because `user_id` is present in a row only when the request grouped by `user_id`. The administrator adds that grouping, with curl's `-g` flag so that the brackets are sent literally:

```bash
curl -g 'https://api.anthropic.com/v1/organizations/analytics/apps/chat/projects?date=2026-03-02&group_by[]=user_id' \
    -H 'anthropic-version: 2026-10-21' \
    -H "Authorization: Bearer $ANTHROPIC_API_KEY"
```

Each row in the response's `data` array names its project twice: `project_id` is the tagged identifier (`claude_proj_...`) and `project_name` is the readable name. The grouping adds `user_id`, a tagged identifier such as `user_...`. The activity itself is in `message_count`, `distinct_user_count` and `distinct_conversation_count`, and the report leaves a blank cell wherever the last one is null, as it is on aggregated rows where a distinct count cannot be computed.

For a view by RBAC group, the administrator sends `group_by[]=rbac_group_id`. Only then do rows carry `rbac_group_id`, with `rbac_group_name` beside it when name resolution is available. The name is null for a deleted group or one whose name could not be resolved. A user counts toward every group they held at any point during the UTC day, so group rows can sum above organization-level totals.